A freelance web developer has been hired to add live video lessons to a language school's website, and she wants to know the order of calls before writing any code. The architecture guide for the Zoom Video SDK for Web answers this. It belongs to the video-sdk skill in the partner-built Zoom plugin in Anthropic's knowledge-work-plugins repository, and it describes the lifecycle as strict: create the client, initialize it, join the session, get the stream, and only then use features and listen to events.

```javascript
import ZoomVideo from '@zoom/videosdk';

const client = ZoomVideo.createClient();
await client.init('en-US', 'Global', { patchJsMedia: true });
await client.join(topic, signature, userName, password);
const stream = client.getMediaStream();
await stream.startVideo();
```

The order matters because the media stream is available only once the join has completed. The guide presents this sequence as one consistent pattern for all features.